**What `policyHelper.refreshIntervalMs` does**

`policyHelper.refreshIntervalMs` makes Claude Code run the policy helper again in the background at a set interval. The policy helper is the executable that computes managed settings, and repeating it lets policy changes reach a session that is already running. When a refresh succeeds, its output replaces the previous managed settings and no restart is needed. When a refresh fails, Claude Code keeps the policy it already has.

```json
{
  "policyHelper": {
    "path": "/usr/local/bin/claude-policy",
    "refreshIntervalMs": 300000
  }
}
```